**Design note: storage planning for a nightly analysis pipeline**

*Context.* Each night the pipeline uploads datasets through the Claude Files API, has Claude analyze them with the code execution tool, and downloads the resulting charts. An input dataset is needed for one week.

*Capacity.* The Files API caps each file at 500 MB and each organization at 1 TB in total. Datasets above 500 MB are split before upload.

*Cleanup.* Every input is uploaded with the form field `expires_in_seconds` set to 604800, which is seven days and lies inside the permitted range of 3,600 to 7,776,000 seconds. The value is fixed at upload and cannot be adjusted afterward. Once the resulting `expires_at` timestamp passes, the content is unretrievable and its space is released from the quota. We rely on expiration only for housekeeping, because it does not guarantee deletion at that instant: content may be kept for a limited period for safety review. A dataset uploaded in error is removed early with `DELETE /v1/files/{file_id}`.

*Inventory view.* Expired files remain in list responses, with readable metadata, for as long as 30 days. The dashboard hides any entry whose `expires_at` is earlier than now and treats `null` as no expiration. An operator can clear an expired entry at once with the same DELETE request.

*Corrections.* Stored files can be neither modified nor renamed, so a corrected dataset is a fresh upload followed by deletion of the faulty one.

*Outputs.* We run on the Claude API, where supported image, video and audio files that Claude produces with the code execution tool, skill-created files among them, are downloaded with signed C2PA Content Credentials.